**Attach the key to a workspace** marks the stopping point when you prepare a customer-managed key for Enterprise Frontier Safeguards (beta) on Claude Models on Google Cloud (Anthropic managed). In the instructions for customer-managed keys, follow the **Claude Platform** tab up to that step and no further. By then you've created the key in Google Cloud KMS and registered it with Anthropic under **Encryption keys**, on the Claude Console's Data retention page. Make it a different key from the bucket's own, which you create along with the bucket.